**Knowing when to stop paging through Claude models**

Code that collects the model list from the Claude API by calling `GET /v1/models` repeatedly needs a stopping condition. Each List Models response provides one as a true-or-false value saying whether additional results remain in whichever direction the request was paging. A loop moving forward can pass the response's `last_id` as the `after_id` query parameter for as long as that value is `true`, and end once it is `false`. The boolean field is named `has_more`.